**Which KoalaFix skill fits the request? A short guide**

Two skills come with the KoalaFix plugin, which claude.com lists in the Claude marketplace: "start" and "koalafix". The descriptions in the listing make it possible to match a situation to one or the other.

*The user has only just added or installed KoalaFix.* This is a case for "start". As the listing describes it, the skill connects KoalaFix and shows what it does, and this takes about a minute.

*The user asks, "How do I sign in to KoalaFix?"* Again the match is "start". Questions about signing in are among its listed uses, together with questions about how to start, set up or connect KoalaFix.

*The question is who on the team is working on what.* That information lives in the team's shared memory, which the "koalafix" skill provides. The same memory also keeps the team's facts, its decisions and its conventions.

*Someone wants to know whether a stored convention or decision was checked.* The "koalafix" memory records, for every item, who checked it and when that check happened, so the answer sits with the item itself.

A quick way to tell the two apart is by subject. Requests about getting KoalaFix connected go to "start", and matters of what the team knows, has decided, does by convention or is working on go to "koalafix".